**I'm a solo founder past MVP and I feel like I'm drowning, but I can't even say what's eating my time. Where does Anthropic's Founder's Playbook say to start?**

Start with an inventory. The Launch stage chapter of Anthropic's Founder's Playbook for building an AI-native startup advises using Claude Cowork to run a structured audit of your current operational load. That audit should document three kinds of things: every recurring task, every decision that lands on your desk, and every workflow that happens only because you personally remember to do it. The playbook's reasoning is that you cannot build systems that free your attention for founder-only responsibilities until you know exactly where that attention is going.